Surfers wait too long for a forecast app's reply. For one beach, Claude requests tide height, swell and wind in a single response, and the Python backend fetches them one after another, adding up three network waits.

With parallel tool use in the Claude API, the developer chooses how a response's tool calls are executed. Running them concurrently lowers latency and is usually safe when the operations are independent and read-only. These three lookups qualify: none changes anything or needs another's output.

```python
tool_uses = [block for block in response.content if block.type == "tool_use"]
results = await asyncio.gather(*(run_tool(t) for t in tool_uses))
```

`run_tool` stands for the app's own async function. Tools with side effects, shared state or ordering requirements might be better run sequentially. All results still go back together in the next user message.